**Self-hosted runner sessions that fail, hang or switch model**

Missing access or quota for a default model can make sessions on Claude Code's self-hosted runner fail, hang or move to another model. The risk arose on December 21, 2026, when version 2.1.354 gave the runner a different default Opus and Sonnet. The first remedy is setting both `ANTHROPIC_DEFAULT_OPUS_MODEL` and `ANTHROPIC_DEFAULT_SONNET_MODEL`. A session that receives `claude-opus-5-6` by name falls outside those variables. When the gateway doesn't have that model, add it there, or use the runner setting `fallbackModel`:

```json
"fallbackModel": ["claude-opus-5-5"]
```